`--stop-timeout` on `docker run` raises the delay between Docker's stop signal and SIGKILL, which is 10 seconds by default. For a self-hosted Claude Managed Agents (beta) worker, set it to 60, or to 210 if the worker is written in Python:

```
--stop-timeout 60     # workers other than Python
--stop-timeout 210    # Python workers
```

Stop the worker with SIGTERM, and this window lets it end an in-flight tool call and upload changed files to a memory store. Under an orchestrator, give the termination grace period the same number of seconds.